**Where in a Python request do I put a 10,000-character limit for files Claude views? Top level, next to `max_tokens`?**

No, the limit goes inside the text editor tool's own entry in the `tools` list, as `max_characters`. With the Anthropic Python SDK, `model`, `max_tokens`, `tools` and `messages` are the arguments to `client.messages.create(...)`:

```python
import anthropic

client = anthropic.Anthropic()

response = client.messages.create(
    model="claude-opus-5-6",
    max_tokens=1024,
    tools=[
        {
            "type": "text_editor_20250728",
            "name": "str_replace_based_edit_tool",
            "max_characters": 10000,
        }
    ],
    messages=[{"role": "user", "content": "Add docstrings to utils.py."}],
)
```

The parameter requires tool version `text_editor_20250728` or later. Your code applies the cut itself, truncating file contents to 10,000 characters whenever it executes a `view` command.